A podcast network wants show notes for its whole back catalog, and the developer must quote a cost before starting. She estimates 40 million tokens of transcripts going in and 4 million tokens of notes coming out of Claude Opus 4.6.

The base rates for Claude Opus 4.6 are $5 per million input tokens and $25 per million output tokens. At those prices the job costs $200 for input and $100 for output, or $300 in total.

Old episodes are not urgent, which makes the job a candidate for the Batch API. Batch API requests receive a 50% discount on both input and output, so the effective rates on Claude Opus 4.6 become $2.50 and $12.50 per million tokens. The same catalog then comes to $100 plus $50, a total of $150.